**Anthropic Java SDK 3.2.0: message threads and reports by dimension**

Version 3.2.0 of the Anthropic Java SDK (2026-10-23) contained two features. The first was support for message threads. The second was a set of usage and cost reports by dimension, and with their arrival the older reports were marked as legacy. Reporting was extended in version 3.7.0 (2026-11-09), which added filtering and grouping by parent organization to the usage and cost reports.